**`-p <name>` when stopping a Compose tunnel stack**

`-p <name>` directs the stop command at another Docker Compose project from the same deployment directory. For a compromised Claude Enterprise MCP tunnel, run the first line in the install's deployment directory, then the second line for each other project from it:

```bash
docker compose down -t 0
docker compose -p <name> down -t 0
```

Run these as soon as the Owner has archived the tunnel and not earlier, since an attacker's tunnel client could otherwise be the only one connected. Open calls are cut.